Updating a work item and updating an environment are authorized differently on Claude Models on Google Cloud (Anthropic managed). When a self-hosted sandbox worker calls `POST /v1/environments/{environment_id}/work/{work_id}`, or that path's `/ack`, `/heartbeat` or `/stop` route, Google Cloud IAM checks `environments.processWork`. Polling with `GET /v1/environments/{environment_id}/work/poll` is checked against it too. The separate permission `environments.update` covers `POST /v1/environments/{environment_id}` and none of those worker actions. Among predefined roles, `environments.processWork` belongs only to User (`roles/claude.user`) and Admin (`roles/claude.admin`).